**Q: Any design for graphing who replies to whom in the Claude Agent SDK email agent demo?**

The closest fit is the Email Thread Visualizer, a use case outlined in the demo's undated UI state proposal. Its persistent data is the `thread_visualizer` state, declared in the TypeScript file `thread-visualizer.ts`:

```typescript
export const config: UIStateTemplate<ThreadVisualizerState> = {
  id: "thread_visualizer",
  name: "Email Thread Visualizer",
  description: "Visualizes email thread relationships",
  initialState: { threads: [] }
};
```

A listener, `thread-builder-listener.ts`, builds the thread relationships. Two components show them: `thread-graph.tsx`, a D3 graph visualization, and `participant-network.tsx`, a network of participants. The actions are `archive-thread.ts`, which archives an entire thread, and `mute-thread.ts`, which mutes a conversation. It is a proposed example and not a confirmed feature.